`thinking={"type": "adaptive", "display": "summarized"}` is the request setting, in Anthropic Python SDK syntax, that combines adaptive thinking with a readable summary of Claude's reasoning in a streamed Messages API response. Under adaptive thinking, Claude determines whether to think. The `display` value `"summarized"` makes the `thinking_delta` events carry the summary text.

```python
client = anthropic.Anthropic()

with client.messages.stream(
    model="claude-opus-5-6",
    max_tokens=20000,
    thinking={"type": "adaptive", "display": "summarized"},
    messages=[
        {"role": "user", "content": "Plan a no-downtime move of a 2 TB orders table."}
    ],
) as stream:
    for event in stream:
        if event.type == "content_block_delta" and event.delta.type == "thinking_delta":
            print(event.delta.thinking, end="", flush=True)
```